An independent developer planning his day wanted to spend it in hands-on sessions run by Anthropic staff. The schedule for Code with Claude London: Extended, on 20 May 2026, listed several such workshops, with all times in British Summer Time (BST).

"How we Claude Code," led by Arnaud Doko, was set for 10:00 to 10:45. Isabella He had "Ship your first Managed Agent" from 11:00 to 11:45. Kevin Chen's "Agents that remember" followed from 12:00 to 12:45, overlapping the lunch period that began at noon. In the afternoon, Ben Lehrburger was scheduled to run "Agent Battle: Mine the most diamonds in 45 minutes" from 15:00 to 15:45. All four workshop leaders were from Anthropic.